**Q: If two of our Claude Code managed settings files both have `permissions.deny`, does one team's list wipe out the other's? Same worry for `env`.**

Neither is wiped. Across `managed-settings.json` and the files in `managed-settings.d/`, lists like `permissions.deny` or `sandbox.network.allowedDomains` are joined and duplicates dropped. Take these two files:

```json
{ "permissions": { "deny": ["Read(./.env)"] } }
```

```json
{ "permissions": { "deny": ["Read(./.env)", "Read(./secrets/**)"] } }
```

The merged list holds `Read(./.env)` once, plus `Read(./secrets/**)`.

Nested blocks such as `env` or `sandbox` merge key by key. Each inner key obeys the same rules: a list inside combines, and a single value inside takes the later file's value. A few keys are exceptions: `fallbackModel` and `modelPicker` are replaced whole, as are same-named entries in `extraKnownMarketplaces` and `managedMcpServers`.